A team preparing to attribute its Claude API requests to individual customers may ask whether prices or invoices will change as a result. By itself, the attribution alters neither. Billing comes into it when the organization uses Linked billing: the customer to bill is then identified by the same per-customer record that attributes the requests, the user profile.